A ticket at a winery group reads: "Add the tasting room staff's email domain so their sign-outs appear in the report." It looks like a five-minute change, and the group enforces single sign-on (SSO) at the top level.

Verifying the domain does make the Compliance API Activity Feed record account-level activities, such as `user_logged_out`, for members on it. The side effect is on access. When the parent organization requires SSO, a newly verified domain requires it as well, for the same products. That applies to each person with an email address on the domain, whether or not they are a member of the organization. Anyone who isn't set up in the identity provider then cannot sign in.

The developer reorders the ticket: first confirm that everyone on the domain exists in the identity provider, then verify the domain.